# The shape of an AskUserQuestion call

AskUserQuestion is the tool that a Claude Code slash command uses to put a structured question to the user during execution. The command-development skill of the plugin-dev plugin (anthropics/claude-plugins-official) documents its parameters with this example:

```typescript
{
  questions: [
    {
      question: "Which authentication method should we use?",
      header: "Auth method",  // Short label (max 12 chars)
      multiSelect: false,     // true for multiple selection
      options: [
        {
          label: "OAuth 2.0",
          description: "Industry standard, supports multiple providers"
        },
        {
          label: "JWT",
          description: "Stateless, good for APIs"
        },
        {
          label: "Session",
          description: "Traditional, server-side state"
        }
      ]
    }
  ]
}
```

The top-level parameter is `questions`, an array. Each object in it has four fields. The `question` string holds the full wording, and `header` is a short label limited to 12 characters. The boolean `multiSelect` sets the selection mode. The `options` array lists the choices, each of which pairs a `label` with a `description`.

Two ranges govern size. One tool call can ask between 1 and 4 questions, and each question should present 2 to 4 options and no more. The call above asks a single question with three options, which falls within both ranges.

Selection mode follows from the boolean. With `multiSelect: false`, as in the authentication question, the user makes one choice. With `multiSelect: true`, the user may pick several options from the same list.

No entry for free-form input appears in the example's `options` array, yet the user still has one. The tool supplies an "Other" choice automatically, and users can always select it to give custom input when none of the listed answers fits.